**Q: I'm new to this, but a colleague told me I could ask Claude's Financial Analysis plugin, in ordinary English, to compare a company with its peers or to check a pitch deck for mistakes. Did she have that right?**

Yes. The Claude marketplace listing for Financial Analysis shows an example prompt for each task. For Comps Analysis, short for comparable company analysis, it offers "Run a comparable company analysis for Stripe against public fintech peers". For Deck Review, the example reads "Review this pitch deck for errors, inconsistencies, and missing data". The first names a company, Stripe, and the peer group to compare it against. The second lists three kinds of problem to look for in the deck.